**I want to label each new thread in my Claude Managed Agents viewer by origin. What on `session.thread_created` lets me tell them apart?**

Two details on the event do most of the work. Check `workflow_run_id` first: when it is non-null, a workflow run created the thread and the value is that run's id. On every thread that a workflow run did not create, the field is `null`.

Next, look at the thread name. `anthropic.advisor` marks the start of an advisor consultation. The remaining case for this event is a subagent thread being spawned in a multiagent session. A `null` in `workflow_run_id` therefore rules out a workflow run but does not prove that you have a subagent, because advisor threads have `null` there too.